"Building an AI-native revenue organization," an Anthropic article from September 15, 2026, describes how sellers prepare for calls. Before every call, it says, they gather account context from multiple systems: the CRM (customer relationship management system), email, call recordings and Slack. According to Anthropic, that work can mean spending thirty minutes on prep for fifteen minutes of conversation.